Claude for Manufacturing, Anthropic's plugin for plant work, can be started in two ways. The first is to install it from the Claude plugin directory and then say "set us up". The second is to run it from a local checkout with this command:

```
claude --plugin-dir .
```

After the command, the user says the same phrase, "set us up", which begins setup through the plugin's `onboarding` skill.